Records written under an earlier version of the contract are still read in the claude-for-manufacturing plugin. The reader takes the fields it recognizes and regards the others as absent, per the README that governs all of the plugin's handoff contracts. This applies to the pulse day record, the one-row-per-site-per-day history that `morning-plant-pulse` stores and later runs read back for the trend. The situation is identified by an older value in the record's `contract_version` field.